**Q: Cleaning up unused AWS KMS keys this week. One is aliased `anthropic-cmek`. Safe to delete and recreate later?**

Leave it alone until you know whether Claude uses it. If that key serves as a customer-managed encryption key (CMEK), deleting it means Anthropic can't recover the data it protects. This is true whether the key is attached to a Claude Platform workspace or added to a Claude Enterprise organization.

Recreating it later doesn't help either. Once a key is in use, neither product lets you remove it or replace it with another one, so a new key can't take over for the deleted one. Check **Encryption keys** on the Claude Console's Data retention page, or on the **Data and privacy** page in claude.ai, before touching it.